**Q: A colleague mentioned a chDB plugin for Claude. I assumed it was just something floating around unofficially, not an actual entry in Anthropic's marketplace. Am I wrong?**

Yes, that assumption is mistaken. chDB is listed as a plugin in Anthropic's Claude plugin marketplace, and its listing page is at claude.com/marketplace/plugins/chdb. On that page the chDB plugin carries the label "Anthropic verified". The listing also has a "Plugin source" entry with a "View source" link. To confirm what your colleague meant, open that address and look for the name chDB and the "Anthropic verified" mark beside it.